# Tempting shortcuts in EFS onboarding, and the correct move for each

A platform serving Claude onboards a customer to Enterprise Frontier Safeguards (EFS) by marking the customer's user profile as eligible and waiting for Anthropic's decision. These shortcuts look harmless but go against the procedure.

**Accepting the default list version.** In the Claude Console, both **Add user profile** and the **EFS eligible** control on an existing profile come with the newest entry chosen under **Eligibility list version**. A match made against an older version calls for selecting that version by hand.

**Editing a profile whenever convenient.** A customer's user profile is meant to stay unchanged. If an edit is needed, keep it to no more than one in any 30-day period.

**Putting several customers on one profile.** The mark extends to a single customer. The count does go up in one case: a customer who serves Claude to their own customers gets two profiles.

**Giving an uncertain customer the benefit of the doubt.** Handle them as a customer without EFS when they have no direct agreement with the platform, when they're absent from Anthropic's eligibility list and not yet approved, or when `programs.efs.status` reads `rejected`.

**Waiting out an odd result.** Three results need troubleshooting instead:

- The status never leaves `pending`. The fix relates to a mark under the zero data retention (ZDR) terms.
- `programs.efs` is `null`, which identifies a customer with no status. It appears as `None` in Python and Rust, `nil` in Ruby and `Optional.empty()` in Java.
- A feature remains `inactive`, which has its own fix.